Staff using Claude for the organization's own work is internal use, and passing a program on to the organization's customers is something else. Anthropic draws this line for one of its beta programs, which covers internal use only until Anthropic approves the company to offer it to customers. The program with this limit is Enterprise Frontier Safeguards, abbreviated EFS.